# How to report progress from a long-running MCP tool

The `build-mcp-app` skill, part of the `mcp-server-dev` plugin in Anthropic's `anthropics/claude-plugins-official` repository, includes a reference file named `apps-sdk-messages.md`. It advises an MCP server to emit progress notifications when an operation runs for a long time. The mechanism rests on a progress token: the client places a `progressToken` in the request's `_meta`, and the server emits its notifications against that token.

**Step 1. Read the token.** The tool handler receives a second argument, `extra`. The token is found at `extra._meta?.progressToken`.

**Step 2. Check that it exists.** Send a notification only when the token is not `undefined`.

**Step 3. Send the notification.** Call `extra.sendNotification` with the method `"notifications/progress"`, and pass the token, the current step index, the total number of steps and a message.

```typescript
// In the tool handler
async ({ query }, extra) => {
  const token = extra._meta?.progressToken;
  for (let i = 0; i < steps.length; i++) {
    if (token !== undefined) {
      await extra.sendNotification({
        method: "notifications/progress",
        params: { progressToken: token, progress: i, total: steps.length, message: steps[i].name },
      });
    }
    await steps[i].run();
  }
  return { content: [{ type: "text", text: "Complete" }] };
}
```

In this loop the notification for a step goes out before that step runs, and every step runs whether or not a token was supplied. The handler returns the text "Complete" once the loop ends.

**One mistake to avoid.** Do not try to destructure `{ notify }` from the second argument. `extra` is a `RequestHandlerExtra`, and the reference states that progress goes through `sendNotification`.